`~~cloud storage` stands for the storage tool that a user connects to the legal plugin in Anthropic's knowledge-work-plugins repository. Two MCP servers are included for this category, Box and Egnyte. The plugin's connector table lists three more products as other options: Dropbox, SharePoint and Google Drive. Plugin files use the placeholder in place of any of these product names.